**Stronger controls over mobile access to Claude**

SSO, IP allowlisting (public beta, Enterprise plans), and device management are the controls to add when blocking Claude Mobile apps by policy isn't enough. A modified app or a custom client falls outside what the policy is built to stop, and a service disruption can suspend a block for a short time. The policy in question is Mobile app restriction, which governs official Claude apps on Team and Enterprise plans.